A platform engineer at a publishing house keeps a spreadsheet by hand that tracks each Claude model's stage of life and whether it can search the web or run code. She would like a Python script to read this from the API.

The Anthropic Python SDK covered that in version 1.12.0 (2026-10-07). The release added lifecycle stage fields and a lifecycle stage filter to `/v1/models`, and it added `line` to model objects. Model capabilities gained web search and code execution support, and `disabled` joined the thinking types listed there.

Her administration scripts need a look during the same upgrade. Version 1.12.0 added `display_name` to RBAC (role-based access control) roles and deprecated `name`, so code that prints a role's `name` should switch to `display_name`. Listing workspaces also gained an `include_default` parameter.